**A built-in server that starts switched off**

Rafael tests desktop software and has heard that Claude Code ships with a built-in server named `computer-use`. He never turned it off, so he is puzzled that it isn't active in his project, and he searches his settings for a block to delete.

He is looking in the wrong direction. Some built-in Model Context Protocol (MCP) servers in Claude Code default to off, and `computer-use` is one of them. These servers are governed by `enabledMcpServers`, an opt-in list that Claude Code keeps per project in `~/.claude.json`. Its counterpart, `disabledMcpServers`, is the opt-out list for other kinds of server, such as user-configured servers and built-in servers that default to on. For `computer-use`, what matters is opting in, and the list that records that choice is `enabledMcpServers`.